A translation-management tool lets Claude update string files in many languages. One morning a file is zero bytes long, and the log shows an encoding exception raised while the edited text was being saved.

The save step belongs to the application's Python handler for `str_replace`, the replacement command of the Claude API text editor tool (`str_replace_based_edit_tool`). An error during that write would leave the file empty, so invalid Unicode must not be allowed to raise one. Passing `errors="replace"` when opening the file for writing makes Python write `?` for invalid Unicode:

```python
new_content = content.replace(old_text, new_text)
# Write ? for invalid Unicode, since an error here would leave the file empty
with open(file_path, "w", encoding="utf-8", errors="replace") as f:
    f.write(new_content)
```

In this snippet `content` is the text read earlier, and `old_text` has already been confirmed to match exactly once. A bad character becomes a question mark, and the rest of the text gets written.